`client.beta.messages.create` is the Anthropic Python SDK method for requesting interleaved thinking (thinking between tool calls) with manual extended thinking. Its `betas` argument carries the beta header, which works on Claude Sonnet 4.6 but is deprecated there. Each response block is then handled by `type`. In this code, `calculator_tool` and `database_tool` are tool definitions.

```python
response = client.beta.messages.create(
    model="claude-sonnet-4-6",
    max_tokens=16000,
    thinking={"type": "enabled", "budget_tokens": 10000},
    tools=[calculator_tool, database_tool],
    messages=[{"role": "user", "content": "What's the total revenue if we sold 150 units of product A at $50 each?"}],
    betas=["interleaved-thinking-2025-05-14"],
)

for block in response.content:
    match block.type:
        case "thinking":
            print(block.thinking)
        case "tool_use":
            print(block.name, block.input)
        case "text":
            print(block.text)
```